Running only part of a Claude Code plugin's eval suite can be done by case name or by tag. A case whose `case.yaml` has `tags: [smoke]`, for instance, is kept by this command:

```bash
claude plugin eval . --tag smoke
```

With several tags, a case stays in the run when it has any one of them; that is the behavior of `--tag <tag>`, which must follow the target. Selecting by name uses a glob passed to `--case <glob>`. Both belong to `claude plugin eval`, available in v2.1.269 or later.